Priya, a front-end developer, opens VS Code on Monday morning, clicks the Claude icon, and gets an empty rectangle where her conversation should be. She has no prompt box to type in and no message to search for.

This is a known symptom of the Claude Code VS Code extension: the chat panel opens empty. The fix has two parts. First, go to VS Code's Extensions view and update the extension to v2.1.309 or later. Second, open the Command Palette with `Cmd+Shift+P` on Mac or `Ctrl+Shift+P` on Windows and Linux, and run **Developer: Reload Window**.

After the reload, the panel may show a notice reading `Claude Code couldn’t load` instead of staying blank. In that case, Priya should try the steps listed in the notice itself.